**Q: My coworker's Claude message box has "Chat" and "Cowork" options, but mine doesn't anymore. Did I lose access to Cowork?**

A message box that no longer shows the "Chat" and "Cowork" options is the sign that you have the new Claude experience, which combines chat and Claude Cowork into one. It's rolling out to Pro, Max, and Ultra plans. On Team and Enterprise plans, it's available where the **Chat and Cowork unified** setting is turned on. Some steps may look different for you than for your coworker. For example, you can create a scheduled task from any conversation by describing the task and how often it should run.